**Q: When Supermetrics tested AI models, was accuracy really the top priority?**

Yes. Anthropic's case study on Supermetrics, the marketing data company behind a Claude connector, says it put accuracy and consistency first in every round of model testing. The reason was the cost of an error: a wrong number in a client report is expensive, because someone spends real budget on it. That same risk had kept many agency teams from trusting AI with client-facing work, even where an AI assistant could have closed the gap left by manual reporting.